**I keep seeing "Cowork" next to Claude's name. Is it another coding tool that only developers can use?**

No, Anthropic aims it at non-technical work. Claude Cowork gives Claude access to your local files and lets it complete tasks autonomously, and Anthropic sums it up as "Agentic capabilities for non-technical knowledge work." Anthropic's customer Q&A with Zapier shows the range: two of the three people interviewed are marketers, and their examples include writing messaging docs, drafting homepage concepts and triaging an inbox. The third is an AI Automation Engineer who used Cowork to analyze engineering operations.